**Q: Which traditional debugging approaches does Anthropic compare Claude against, and what's supposedly wrong with them?**

Four conventional methods appear in Anthropic's October 2025 article "Fix software bugs faster with Claude": parsing logs and stack traces, reproducing the issue locally, adding instrumentation (extra logging and observability) and redeploying, and reviewing recent code changes. Anthropic does not call these methods broken. Its position is that they work but are slow, since every step demands deep context about the system plus correlation work. That overhead, in the article's words, "stretches a 20-minute fix into a 3-hour investigation."